**Successful status, charged tokens, unusable JSON**

Error handling that only inspects HTTP codes can let a bad structured outputs result through. The Claude API can return 200, charge for the response, and still deliver empty `content` or JSON that is truncated or absent. On models later than Claude 5.5, this combination can come with `stop_reason: "schema_enforcement_failed"`, meaning the output didn't fit the JSON schema. Expect different delivery on Amazon Bedrock, on message threads, in batch results, and through OpenAI SDK compatibility.